# Self-test: preparing to call the Claude API

Answer each question before reading the response under it.

**1. Put these in order: send a request, authenticate, create an account.**

The Claude Console account comes first, created at https://platform.claude.com/. Authentication follows, through either a sign-in with the `ant` CLI or a new API key. The request is last, and it can go out by cURL, by `ant`, or from a short program using an Anthropic SDK.

**2. A developer on Go 1.25 wants to build `ant` from source. Is that version enough?**

No. The source install needs Go 1.26.11 or a newer release:

```bash
go install github.com/anthropics/anthropic-cli/v2/cmd/ant@latest
```

**3. That install finished, yet the shell can't find `ant`. Where is the binary?**

It is in `$(go env GOPATH)/bin`. Put that directory on `PATH` with `export PATH="$PATH:$(go env GOPATH)/bin"`.

**4. A Windows user signed in with `ant` inside Windows Subsystem for Linux (WSL) and plans to launch a Python script outside WSL. What should change?**

The script should run inside WSL, where it will find the sign-in. Installing the CLI in WSL with `curl -fsSL https://platform.claude.com/install/ant.sh | sh` is a valid route on Windows, provided that code relying on a WSL sign-in runs there as well.

**5. Which commands create a Python project with the Anthropic SDK installed?**

```bash
mkdir claude-quickstart && cd claude-quickstart
python3 -m venv .venv && source .venv/bin/activate
pip install anthropic
```

The first line makes and enters the directory, the second creates and activates a virtual environment named `.venv`, and the third installs the SDK into it.